**A dollar figure that nobody remembers entering**

Having inherited a plant nursery's product-description tool, a new maintainer opens its spending settings and finds an amount already filled in. No teammate recalls choosing it.

The tool runs on Claude Models on Google Cloud (Anthropic managed), and the page is `platform.claude.com/spending/spend-limits` in the Claude Console. That page displays the cap of the organization's usage tier and lets the organization set lower limits. As long as the organization hasn't set a value, **Monthly spend limit** mirrors the tier's cap, so the unexplained number may be just that. An organization whose tier has no cap sees **No limit set** there.

To choose a smaller amount, the maintainer sets **Monthly spend limit** on the same page. A limit requires at least one recipient for spend limit emails, and the Claude Console asks for one if none has been added.